Cluster nodes that are not permitted to reach `us-docker.pkg.dev` can still take part in installing or upgrading an MCP tunnel stack in Claude Enterprise. The connection that Helm, cluster nodes, and Docker need at install and upgrade time is outbound 443 TCP, and its destination may be either that host or a registry you operate as a mirror. In such a network, your own registry mirror is the destination to put in the firewall rule.